`OTEL_METRICS_INCLUDE_ENTRYPOINT` adds the `app.entrypoint` attribute to Claude Code's OpenTelemetry metrics and events, which makes it possible to compare active users across surfaces such as the CLI and Claude Desktop.

```bash
export OTEL_METRICS_INCLUDE_ENTRYPOINT=true
```

With it on, count distinct `user.account_uuid` values per entrypoint on `claude_code.user_prompt` events. A setup that exports only metrics can count on `claude_code.token.usage` instead. Two limits apply: `user.account_uuid` doesn't identify people in Claude Tag channel sessions, and sessions with no Claude account don't have it.